Mei maintains a mobile app's repository with one setup script for everyone. On laptops the dependencies are already installed, but when Claude Code runs in the cloud the script has extra work to do. Her current trick is guessing from the machine's hostname.

Claude Code supplies a direct signal. The environment variable `CLAUDE_CODE_REMOTE` is set automatically to `true` when Claude Code is running as a cloud session. Mei doesn't set it herself; a hook or setup script reads it to detect whether it is in a cloud session.

```bash
if [ "$CLAUDE_CODE_REMOTE" = "true" ]; then
  echo "Cloud session: installing dependencies"
fi
```

The comparison is against the word `true`, not `1`. With this check in place of the hostname guess, the same script serves both her teammates' laptops and Claude Code cloud sessions.